**I'm writing up an inventory of the API routes we call. Which endpoints fall under the Claude Managed Agents ZDR and HIPAA status?**

Three endpoints are listed for it:

- `/v1/agents`
- `/v1/sessions`
- `/v1/environments`

They match core Managed Agents concepts: the agent (model, system prompt, tools, MCP servers, skills), the session (a running agent instance), and the environment (configuration for where sessions run). For these endpoints, Claude Managed Agents, currently in beta, is not eligible for Zero Data Retention (ZDR) and not eligible for HIPAA. The ZDR status has one exception, self-hosted Managed Agents under Legacy ZDR, while the HIPAA status applies to every Managed Agents sub-feature.